`allowedPluginMarketplaces`, then in beta, was changed for third-party (3P) deployments in Claude Desktop v1.37937.0 (2026-08-25). A `url` marketplace hosted on the bootstrap server's own origin became able to use `credentialKind: "inferenceCredential"`. Such a marketplace is fetched with the same sign-in the app already uses for its bootstrap configuration. The option was described only for marketplaces on that same origin.